Displaying a fetched page's address and text means reading two depths of one block in the Claude API response. For a plain-text page retrieved by the `web_fetch` server tool, the address is at `content.url` and the text is at `content.content.source.data`, with `media_type` set to `text/plain`. The enclosing block, tied to its call by `tool_use_id`, is `web_fetch_tool_result`:

```json
{"type": "web_fetch_tool_result", "tool_use_id": "srvtoolu_...", "content": {"type": "web_fetch_result", "url": "...", "content": {"type": "document", "source": {"type": "text", "media_type": "text/plain", "data": "..."}}}}
```